**Getter named `total()`, not `getTotal()`. Does the Claude Java SDK care when it builds a structured outputs schema?**

Yes, annotate that method with `@JsonProperty`. For a `private` field exposed through a `public` getter, the Claude Java SDK takes the JSON schema property name from the getter. A conventional pair needs nothing extra: a `private` field `myValue` with a `public` method `getMyValue()` produces a property called `"myValue"`. A getter whose name doesn't follow that convention needs the Jackson annotation.

```java
static class Invoice {
    private String myValue;
    private int total;

    public String getMyValue() { return myValue; } // "myValue"

    @JsonProperty
    public int total() { return total; } // non-conventional name
}
```

Declare the class as top-level or `static` nested, because the SDK deserializes responses with Jackson, which can't instantiate non-static inner classes.